**People tell my Claude Code agent they're finished in a dozen ways. I was going to fold those wordings into one scenario and not write a bullet for each. Does plugin-dev agree with that?**

It does. The plugin-dev agent triggering guide recommends mentioning phrasing variation in prose inside a single scenario and advises against multiple near-duplicate scenarios. A scenario here is one bullet in the agent body's "When to invoke" section, describing a situation the agent should respond to. The guide's summary illustrates the technique with the wording "any phrasing — 'ready to ship', 'looks done'". One bullet states the user's intent, notes that any phrasing counts and gives a few sample wordings, which removes the need for several bullets that differ only in the literal phrase.